**The Brand Guidelines example skill**

Brand Guidelines is an example custom skill in the Claude Cookbook tutorial of October 15, 2025, built so that documents follow corporate brand standards. It keeps colors, fonts and layouts consistent, ensures logo placement and usage, and maintains a professional tone and messaging across Excel, PowerPoint and PDF documents. The upload goes through the tutorial's Python helper `create_skill`, a wrapper around `client.skills.create`, where `SKILLS_DIR` points to `custom_skills`:

```python
brand_skill_path = SKILLS_DIR / "applying-brand-guidelines"
result = create_skill(client, str(brand_skill_path), "Corporate Brand Guidelines")
```